# One model turn, traced through Inference hooks frames

Suppose a Claude Enterprise organization (the only kind that can use Inference hooks) runs an AI security server, the HTTPS service that Anthropic calls for allow or deny verdicts. This trace follows one turn in which Claude calls tools.

**Step 1: the prompt frame.** Before the model call, the server receives the conversation so far.

**Step 2: the tool call frame.** Claude replies with a sentence of text and two tool calls. Anthropic posts a single frame listing both. It arrives at the endpoint that received the prompt frame, with identical headers, signature, and top-level fields. Three things distinguish it:

- `type` is `"tool_call"`.
- `messages` contains just the new `assistant` message: its `text` blocks and one `tool_use` block per listed call, in the order the model produced them. The prompt frame already carried the earlier turns.
- Every `tool_use` block includes `tool_info`, an object saying who runs or provides the tool.

The server takes the last entry of `messages` rather than the first, since a later protocol revision may put earlier messages ahead of it. If `session_id` is set, it matches the value from step 1. The `request_id` belongs to this frame and is just as opaque as the prompt frame's.

**Step 3: the verdict.** The answer applies to both calls together. Allowing one and denying the other isn't possible.

**Step 4: nested calls.** If one call runs code in the code execution tool and that code makes tool calls of its own, Anthropic sends them in separate tool call frames before they run.

Step 2 doesn't always happen. Some tool calls might be left out of these frames, and a response made up only of such calls generates no tool call frame at all.